**Does programmatic tool calling fit? One question decides**

Programmatic tool calling has Claude write code that calls an agent's tools, and Claude writes that code before any tool runs. The test for fit is therefore one question: could a rule for the results be written before seeing them? If yes, the feature fits. "Keep the 3 services that fail most" is such a rule. If no, the feature is a weaker fit, because Claude has to read each result to decide what to do next. Reading logs works this way when each log tells Claude which log to search next.